**Measuring throughput with the on-demand orchestrator**

Throughput needs a counter that survives long enough for `rate()` to work, and short-lived runners' end-of-session counters often do not. In a Claude Code self-hosted environment with the on-demand orchestrator, which launches runners as sessions queue, the orchestrator is long-lived, so count its successful `spawn-runner` hook calls. Expect the figure to differ from the number of sessions: pre-warming adds invocations, and so does spawning more than once for one session. The series to query is:

```text
claude_code_self_hosted_orchestrator_spawn_hooks_total{result="ok"}
```

Self-hosted environments are in public beta for Team and Enterprise plans.